A marketing agency plans to hire ten people in spring, and its office manager wants to know when their Claude access gets paid for. On a usage-based Claude Enterprise plan, the organization pays upfront for however many seats the plan has when the annual billing cycle begins. Seats added during the term are charged immediately, prorated for the remainder of the year. Suppose the agency's plan starts on January 1 with 50 seats. It pays for those 50 at the start. If the manager adds 10 seats on April 1, the charge for the remaining months comes right away and doesn't wait for renewal. He should count carefully before adding them if the agency is on a self-serve Enterprise plan, because self-serve plans don't allow seats to be removed mid-term.